When a dynamic workflow in a Claude Managed Agents session (beta) creates many threads, a developer may worry that they crowd out the child threads a coordinator agent delegates to. They don't. Threads that belong to a workflow run, recognizable by a non-null `workflow_run_id`, are left out of the count for the session's 25-child-thread limit.